**Will Claude just paste hardcoded numbers into my forecast model?**

I've avoided AI for modelling because I expected static values that I can't trace. Is that what I'd get?

Not if the source files are where Claude can work on them. Keep the driver model and the prior memo in Claude's working folder, the folder you give it access to in the Claude desktop app, or in a connected spreadsheet. With that setup, Claude writes the new forecast periods and the scenario tabs back as working formulas, placed next to the original.

So when you ask it to extend the model four quarters and run base, upside and downside cases, the additions arrive as formulas beside your existing model. The condition to remember is file location: working folder or connected spreadsheet.